# Decision guide: which Claude Platform credential reads what in Safety Cases

The Safety Cases API is a beta part of the Compliance API. On Claude Platform, several credentials touch its data, and they differ in reach. Keep two kinds of data apart. Safety Cases and Safety Notices are records that never contain a message's prompt or response. Flagged messages are read separately.

**You need to list cases and respond to them.** Use a Console Admin API key created while the API is available to your organization. It is automatically given `read:compliance_review_cases` to list and read Safety Cases and Safety Notices, and `write:compliance_review_cases` to respond to a case. It sees its own organization's cases and no others, parent organization or not.

**You need the text of a flagged message.** Get an access token. Since the case record holds neither prompt nor response, reading the case won't show it.

**You hold a key with `read:org_audit`.** Where the API is available, this key can read Safety Cases and Safety Notices on two conditions: they belong to the key's own organization, and that organization has a parent organization.

**You want to know which other keys can see flagged messages.** In some organizations, keys with `read:org_audit` can read them, and so can keys with `read:compliance_user_data`. Some of those keys reach the flagged messages of every organization under their parent organization, which is wider than the single-organization limit that applies to case records.